**What tools does the Claude Academy connector add? Can any of them change things?**

The Claude Academy connector, which connects Claude to Anthropic's free learning site at academy.claude.com, gives Claude 4 tools, and all of them are read-only. They are `search_academy`, `get_content`, `list_content`, and `show_content`. Between them, Claude can search the catalog, fetch the text of one item, list what is published, and display an item. None of the four is a write tool, since each only reads Claude Academy material. Note also the language: the content that these tools return from Claude Academy is in English.